**Window resizing in Layers API Immersive Mode**

Immersive Mode in the Zoom Apps SDK Layers API draws a custom layout over the entire meeting view. When the Zoom meeting window is resized in this mode, the app itself must move and resize the participants and images it has drawn. The Zoom plugin's Layers API reference marks this as an Immersive-only concern: Camera Mode, which overlays the user's own camera feed, draws to a fixed `renderTarget` and is not affected.